An AWS IAM role appears as the creator in the example response for archiving a Claude Managed Agents memory store on Amazon Bedrock, a beta operation. The role is given by the `arn` value `arn:aws:iam::111122223333:role/ExampleRole`, the `role_id` value `AROAEXAMPLEID` and `"type": "role_actor"`. These three keys sit inside the `created_by` field. The same example store shows `{"type": "managed"}` as the value of a separate field, `backend`.